A startup's chief product officer was about to propose rebuilding her product so that AI agents work inside it as teammates, and she wanted advice from a company that had already done so. monday.com's team offered five lessons for companies planning a similar rebuild in Anthropic's article of August 20, 2026:

1. The mental model is harder to change than the technology.
2. Small teams move faster when everything is changing at the same time.
3. Adoption depends on trust as much as it does on capability.
4. Capability needs infrastructure to match.
5. Build on what already works.

These come from monday.com's move to an agent-first platform built around Claude, which launched in May 2026. She used the five headings as the outline for her proposal, asking under each one how ready her company was.